`jti` and `delegating_jti` are two optional identifier fields on the `claude_code_credential_revoked` activity in the Claude Compliance API (`GET /v1/compliance/activities`), and they mean different things. `jti` is the unique identifier of a revoked Claude Code credential, stored in canonical form; it records that the credential and its delegates were revoked. `delegating_jti` marks a chain revoke, in which every credential delegated from the named one was revoked while the named credential itself was not.